**Reviewing a pull request that moves us from Claude Opus 5.5 to Claude Fable 5.2. We're set up with customer-managed encryption keys. Which request fields should be gone?**

Look for two: `strict: true` on tool definitions and `output_config.format`. Both belong to structured outputs, the feature covering strict tool use and JSON outputs. In an organization with customer-managed encryption keys (CMEK), Claude Opus 5.5 supports structured outputs, but Claude Fable 5.2 doesn't. Picking Claude Mythos 5.2 wouldn't help, since structured outputs are unavailable for it in CMEK organizations as well.

Also confirm that the pull request adds validation. With those fields removed from the migrated requests, your own code is responsible for checking the output, so approve it only once that check is in place.